**Q: The Claude 4 Invite Sweepstakes was US-only and open in all 50 states, right?**

Both parts are mistaken. Anthropic's 2025 Claude 4 Invite Sweepstakes accepted residents of the United States, but it excluded Florida, New York and Rhode Island. It also reached well beyond the US: residents of Argentina, Austria, Barbados, Bermuda, France, Germany, Ireland, Japan, Latvia, New Zealand, Serbia, South Africa, South Korea, Switzerland and the United Kingdom could participate. The promotion was void where prohibited. Residence was one of several requirements, since participants also had to be 18 or older and hold a registered Claude.ai account.